**What can Claude Tag actually make out of a Slack conversation? I assumed it just answers questions in chat.**

It does more than reply. Claude Tag turns a Slack discussion into an artifact that you name. Typical examples are a decision doc, a reply you can send to a customer, a status memo, a filed ticket, a planning outline, or a hosted web page.

In Claude Tag, "artifact" means a generated document, page, chart, or file that Claude posts or links in the thread for the team to use, as opposed to a chat reply. What you get depends on your prompt, so say which artifact you want when you mention `@Claude`.